# How to work through the Claude Cookbook's Agent SDK series

The Claude Cookbook includes a series of recipes devoted to the Claude Agent SDK, Anthropic's SDK for building agents. A recipe in this series is a Python notebook. Taken together, the notebooks lead from a simple research agent up to sophisticated multi-agent systems. These steps describe how to approach them.

1. **Check whether you have built anything with the Agent SDK.** If you have not, run a minimal agent before taking on a full application. Either the Agent SDK quickstart or the Hello World project fills this role. The quickstart offers Python as well as TypeScript, which makes it the closer match for the Python notebooks, whereas Hello World is a TypeScript project.

2. **Open the one-liner research agent.** This notebook is where the series begins.

3. **Move forward in order.** The recipes are a sequence and not a set of independent samples. Each notebook rests on the previous one and brings in new concepts and capabilities, so a reader who jumps ahead misses what the skipped notebooks introduced.

4. **Continue to the multi-agent notebooks.** The series progresses toward sophisticated multi-agent systems, and the earlier recipes supply the groundwork for them.

5. **Look beyond the series when your question changes.** The Agent SDK notebooks are one part of a larger collection. Browse the full Claude Cookbook for recipes that span Claude products.

For example, a Python developer who mainly wants a multi-agent system still opens the one-liner research agent first, then follows the notebooks forward until the series reaches multi-agent designs.